"If the agent can run code, what stops it from reading my connection string?" An infrastructure engineer at an online marketplace asks this before letting a Claude agent query the company's MongoDB Atlas cluster. His first draft pasted the URI into the place where the agent runs, and he didn't like it.

The Claude Cookbook's MongoDB Atlas design for Claude Managed Agents splits the responsibilities so that this isn't needed. Managed Agents runs the agent loop and the sandbox on Anthropic's side. The developer's own application owns the data path to MongoDB, which in the Python notebook is a host-side `pymongo` connection that uses the `MONGO_URI` setting.

With this split, the agent reasons over whatever MongoDB retrieves and writes its verdict back, yet the database credential never enters the agent context or its sandbox. The engineer keeps the URI in his application.